**Q: A colleague told me Anthropic treats tools like Claude Code as a basic expectation for engineers, and says the benefit isn't limited to big companies. Did Anthropic really say that?**

Your colleague has it right. In its guide "Scaling Agentic Coding Across Your Organization," Anthropic says that over the year before the guide was written, agentic coding tools like Claude Code became "table stakes for engineers," meaning a baseline that engineers are expected to have. The same sentence describes these tools as "serving as a force multiplier for organizations of all sizes," so the claim covers small organizations as well as large ones. Both statements are Anthropic's own characterization of that year, and the guide uses them to set up its question for technical leaders about scaling the tools beyond early adopters.